Someone moving a Managed Agents deployment script from the direct Claude API to Claude Platform on AWS, or to Google Cloud (Anthropic managed), can leave the beta header alone. Each platform's example Create Deployment call (`POST /v1/deployments`) identifies the beta with one identical value, `managed-agents-2026-04-01`. The header that carries this value is `anthropic-beta`, giving the full line `anthropic-beta: managed-agents-2026-04-01`.